An audiobook producer's alert for rapid security edits looks only at records saved since its previous run. Seven edits by one person were saved before a run and four stragglers after it, so neither run saw enough to fire.

The sample Security posture burst rule on Claude Platform treats counting and alerting separately:

```sql
type == "org_security_control_attestation_updated"
AND actor.type == "user_actor"
| group by organization_uuid, actor.user_id over a sliding 1 hour of created_at
| where count(distinct id) >= 10
```

Count over every Compliance API Activity Feed activity stored in the SIEM (security information and event management system), so that late activities join a burst whose other activities were stored earlier. Alert only for a group holding an activity stored since the rule's last run. Here the stragglers bring the group to eleven. Counting by `created_at` measures the person's pace, not the ingestion's. The 10 and the 1 hour are example values.